Doctolib's next priorities, as stated in Anthropic's Claude Code case study, were to replace line-by-line code review with a risk-based model in which AI assesses how much scrutiny each change requires, and then to turn to deploying and validating code. Mike Aidane, VP of Platform Engineering at Doctolib, said: "Our vision is a software factory where engineers build and maintain the agentic loops." He added: "Agents write most of the code. Engineers decide when to step in, steer, or raise a concern."